When you release a Claude Code plugin, its version can be recorded in two places: the plugin's own `plugin.json` and the marketplace entry that lists it. One shell command compares the two first and then writes an annotated git tag for the release, with a name such as `formatter--v1.0.0` (the pattern is `<name>--v<version>`). That command is `claude plugin tag`, which you run from your shell or a script, outside a Claude Code session.

```bash
claude plugin tag plugins/formatter
```